**Server addresses that a workload authorization grant can't use**

Several kinds of address are ruled out when an agent in Claude Managed Agents calls an MCP server through a workload authorization grant (beta): one with a non-default port, a hostname that isn't public or isn't ASCII, a trailing dot on the hostname, an embedded username or password, or more than 2,047 characters. An MCP tunnel is excluded as a target too. These rules govern the `wag` credential's `mcp_server_url` field, named `mcpServerUrl` in Java, `mcpServerURL` in PHP, `McpServerUrl` in C# and `MCPServerURL` in Go.